Migration to Claude Managed Agents (beta) can begin from either of two places. The first is a custom agent loop written against the Messages API. The second is an agent built with the Claude Agent SDK. Separately, an existing agent can be moved to a new model. Amazon Bedrock is a special case: parts of the general migration guidance do not apply there as written, so Bedrock users should start with the Bedrock-specific material, Claude Managed Agents for Amazon Bedrock.